**Q: So `quote-build` flatly refuses any intake form that's still in draft, right?**

Not flatly; there is one route through. In the claude-for-manufacturing plugin, the `quote-build` skill consumes the intake form that `customer-inquiry-intake` emits, and it reads the form's `bid_decision_state` (`draft`, `confirmed` or `declined`) rather than inferring approval from context.

A form still in `draft` is quoted only if the estimator says so in the run. When that happens, the quote records that it proceeded on an unconfirmed recommendation. Without that instruction from the estimator, a draft form is not quoted. The intake skill's recommendation is always `draft`, and only an estimator can move the state to `confirmed` or `declined`.